An events coordinator's team used Claude in a Slack channel to plan a trade show. The show is over, and the administrator wants that channel's leftovers cleared while every other team keeps using Claude. Her first thought was to uninstall the app, which would delete the whole workspace's Claude data.

Claude Tag, the Claude app for Slack, has a narrower action: removing the channel's scope. A scope is a channel, a workspace, or the whole organization. She opens the channel's page under **Claude's access > Channels**, and if the **⋯** menu lists **Remove this scope**, she chooses it. That deletes the channel's sessions, memory, routines, and published artifacts.

Claude may still answer there afterward, if the workspace's own setting is on, or the workspace has none and the **Slack** page's setting is on. Running `/remove @Claude` in the channel first stops that.